**Pass** and **Warning** are the two results of skill and plugin security scanning on the Claude Enterprise plan that let a member use a skill directly. With **Pass**, the skill appears with no message. With **Warning**, the skill is marked **Caution**, and a banner tells the member to use it only if they trust the source.